Halfway through unblocking the Claude Console for a team that builds a chess-coaching app, an administrator stops at **Access to Google data** in the Google Admin console. She prefers to name exactly what the app may ask for, and she messages the developer: which values go in?

The option she wants is **Specific Google data**. Under it, the app can request only the scopes (named permissions) that the administrator specifies. For the Claude Console of Claude Models on Google Cloud (Anthropic managed), all three of these have to be specified:

```text
openid
email
https://www.googleapis.com/auth/claude.api
```

The `email` scope is also written `https://www.googleapis.com/auth/userinfo.email`, so the two spellings count as one entry. These three are the only scopes the Claude Console requests. After specifying them, she clicks **Continue**, reviews the settings and clicks **Finish**. The change can take up to 24 hours to take effect.